**Q: New to this. Does the Productive connector let Claude work with our docs and reports too, or just tasks and hours?**

Docs and reporting are both included. For docs, Productive's listing on the Claude marketplace says the connector can create, edit and delete pages and comments, and drafting a page is one of the listing's example uses. For reporting, the connector can query reports across five areas: budgets, time, financials, projects and people. Its tool list includes two tools named for reports, `describe_report` and `query_report`. The listing says Claude works with live data in your Productive workspace and respects the permissions you have in the Productive app.